A budget analyst finished a temporary assignment, and IT took her out of the project's directory group. Her organization owner in Claude for Government expected her access to drop back, yet she still has the project team's models and spend limits.

That is how group mappings to a seat tier behave. A seat tier is a named level of access, and someone who leaves a mapped group keeps the tier, with its models and spend limits, until another mapping or an owner moves them. The same holds when the group's mapping is removed. On a tier with a seat limit, a reconciliation (the pass that applies directory pushes to the user list) can move them too.

To change her tier lastingly, the owner should have her placed in a group mapped to the right tier, since manual changes on the Users page can be overwritten at the next reconciliation.